A bootcamp student asks her mentor what actually happens when her coding assistant says it is handing a job off to a helper. Is it the same conversation, or something separate?

In Claude Code, that helper is called a subagent, and it is separate. Anthropic describes a subagent as an isolated Claude instance with its own context window. Once Claude spawns it, the subagent works independently to read files, explore code or make changes. When the task is complete, it returns only the relevant results to the main conversation. Anthropic's guide compares subagents to the browser tabs of a Claude Code session: "a place to chase a tangent without losing the main thread." The student can start one herself with a request such as "Use a subagent to explore how authentication works in this codebase".